How many cases switch between pass and fail when nothing has changed? The developer of a Claude-powered crossword-clue generator has never measured it, yet accepts any edit that turns two more cases green.

Eval hill-climbing, the cycle of changing a Claude app and re-scoring it on a fixed eval, supplies that measurement for free. A no-change control, a re-run without the candidate change that is scored next to the candidate, also estimates the same-environment flip rate: how often outcomes move on their own. That rate is a noise floor, and the keep gate, the gain a change must show to be retained, should not be set inside it. If the control flips four cases by itself, a two-case gate is too low, because a change smaller than the noise floor is kept or reverted largely by chance. More reps or more cases lower the floor.